Managed Agents, the Claude Platform feature that provisions a container per session as an agent's workspace, is in beta, and its API requests therefore need a beta header. The Anthropic SDK supplies the right header automatically on the Managed Agents namespaces (such as `client.beta.agents.*` and `client.beta.sessions.*`) and on `client.beta.memory_stores.*`. One call falls outside this: listing a session's files with `files.list` filtered by `scope_id`. There the developer passes `managed-agents-2026-04-01` by hand, because `client.beta.files` does not add it.